A bypass rule on a TLS-intercepting forward proxy for MCP tunnels in Claude Enterprise has a destination side and a source side. The destinations are the two hostnames `maple.relay.anthropic.com` and `elm.relay.anthropic.com`. The sources should be the egress addresses of the tunnel stack and nothing wider, which leaves other machines subject to inspection and Tenant Restrictions. A rule built this way is how you exempt the tunnel client.